Within 5-7 business days, most principal investigators who apply for Anthropic's promotional seats have their application reviewed. Approval arrives by email, and from that point seats can be added with no further wait. Before the review, the applicant has to give a brief description of their research and confirm which institution they are affiliated with. These steps make up the application process for the Claude Team plan for scientists.